Remote session transcripts in the Compliance API come from sessions in the cloud. Leaving aside Claude Tag sessions, they have no default retention period. Your users control retention by default, and your organization's retention policy also applies to sessions that Claude starts from a chat. The Compliance API cannot return deleted content. If chat content or remote transcripts must be kept after deletion, as under a legal hold, export chat, file, artifact, and remote session content to your own archive as you ingest it.